A game studio's tools programmer maintains a Claude Code extension that other teams' extensions call. One of its operations produces results gradually, and she would like to hand them over piece by piece. She also wants to know who depends on her code before she changes it.

In Claude Code such extensions are mods, and what a mod provides for other mods to call is a noun. Version 2.1.333 added streaming methods to nouns. She writes the method as `async function*`, and if she gives it a second parameter with no default, that parameter is handed `{ signal }`.

For her other question, the same release added a `Used by` row to `/plugin`. It lists the mods that call a noun a mod provides, so she can check it to see which mods rely on hers.